Model Context Protocol (MCP) is a communication layer that provides Claude with context and tools. A developer who adopts it is spared a large amount of tedious integration code, because the tool functions do not all have to be built inside the developer's own application. Specialized servers, called MCP Servers, take on that heavy lifting. An application that needs Claude to work with GitHub data, for example, can get its tools through MCP instead of implementing each one by hand.